A solar installer runs a proposal writer and a stock-reorder bot against one Okta authorization server. Only the proposal writer should get through to the Claude API today, though the developer expects to admit apps by some other attribute later.

The `match` block of a federation rule handles both cases. In Workload Identity Federation, the rule matches Okta JWTs that are exchanged for short-lived Anthropic access tokens. Okta sets the `sub` claim of a `client_credentials` token to the service app's Client ID, so that ID goes in `subject_prefix`:

```json
"match": {
  "subject_prefix": "0oa1b2c3d4e5f6g7h8i9",
  "audience": "https://api.anthropic.com"
}
```

To match on something other than the Client ID, she adds a claim to the access token in the Okta authorization server's **Claims** tab. The rule can then match on it with the `claims` map or with a Common Expression Language (CEL) `condition`.